**Before I pay for Claude Fable 5's default effort on every call, is there evidence one step like `medium` holds up?**

There is, on four benchmarks. Effort is a per-request setting that trades cost against intelligence. Anthropic ran Claude Fable 5 on WideSearch, DeepWideSearch, BrowseComp and GDPval, and `medium` effort reached the same accuracy as the default on every one of them. It did so at about 70% to 87% of the default's cost. The extra spend at the default produced no measurable improvement over `medium` on any of the four.

That result belongs to Claude Fable 5 and to those benchmarks. Many of the benchmarks Anthropic used are public, so run `medium` against your own tasks before you switch.